The `oauth_exchange` credentials block in a self-hosted Claude Managed Agents server's settings file configures short-lived tokens for a model gateway:

```yaml
inference:
  credentials:
    supplier: oauth_exchange
    assertion:
      url: "https://app.example.com/assertion"
      auth: { type: mtls, cert_file: /etc/callback/client.pem, key_file: /etc/callback/client.key }
    exchange:
      token_url: "https://login.example.com/oauth2/token"
      grant_type: "urn:ietf:params:oauth:grant-type:jwt-bearer"
```

`assertion.url` is the address of the HTTP callback that you build, which returns a signed statement called the assertion. `assertion.auth` authenticates the server to that callback, here with a client certificate. Under `exchange`, `token_url` names your OAuth token endpoint, and `grant_type` is sent there along with the assertion.